**Getting in the door before installing anything**

A team building a crop-planning assistant for farm cooperatives wants to run its agent servers on its own Kubernetes cluster. One engineer can't find a way to begin and wonders who can grant access.

Self-hosted Claude Managed Agents fits this plan, and it has to be requested. To ask for access, contact your Anthropic account team.

The engineer may not need a new request at all. If a Claude Console organization that they belong to already has access, the path is shorter:

1. Sign in to the Claude Console at https://platform.claude.com.
2. Switch to the organization that has access.

So the engineer first asks colleagues whether one of the company's Claude Console organizations was already granted self-hosted Claude Managed Agents, and goes to the Anthropic account team if none was.